# How to Prepare to Facilitate the AI Fluency for pK-12 Train the Trainer Workshop

These steps are for a pK–12 educator who plans to run an AI fluency workshop for colleagues using the Claude Academy course AI Fluency for pK-12 Train the Trainer.

**1. Build your own fluency first.** Complete AI Fluency for pK–12 Educators before you facilitate. This is a recommendation, and its purpose is that you work through the 4D Framework yourself before you guide anyone else through it.

**2. Decide whether you want more background.** AI Fluency: Framework & Foundations is an optional extra for participants who would like a deeper foundational understanding.

**3. Arrange an AI tool.** Learners are advised to have one available for hands-on practice. You will see Claude.ai in the course's examples, but you are not tied to it, because any AI tool works.

**4. Take the Welcome part.** It is a single lesson about the shift from learner to trainer. It covers what facilitating AI fluency for colleagues means and how the course prepares you to lead the workshop with confidence.

**5. Work through the pK-12 Train the Trainer Kit part.** Its three lessons cover how to use the kit, the slide deck together with its facilitator guide, and the learner workbook.

**6. Run your session with the kit.** The materials are ready to run. You get the slide deck, the facilitator guide that accompanies it, and a learner workbook containing grade-band exercises, meaning exercises organized by ranges of grade levels.